The **Feedback** option in the Claude Console lets members send ratings and comments if they choose to. On Claude Platform, that feedback is encrypted with Anthropic's key, not with a customer-managed encryption key (CMEK). Some features that store data under Anthropic's key can be turned off in **Settings**, but feedback has no setting that turns it off.